# Worked Example: From a Domain Name to a Token Profile with the Nansen Plugin for Claude

Suppose a user has seen a .eth domain mentioned and wants to know what its wallet holds. The Nansen plugin, which brings crypto and blockchain analytics into Claude, supports each step below, according to its Claude marketplace listing.

**Step 1: Sign in.** The plugin requires a Nansen account. Of its 16 tools, 13 are data tools, which are read-only and use Nansen API credits. The remaining three are feedback tools, which are free and cannot trade or move funds. The research steps that follow draw on Nansen data, so the user should expect them to use credits.

**Step 2: Resolve the name.** Before digging in, the user asks Claude to find the domain. Name resolution also works for a .sol domain, a token, an entity or an address label.

**Step 3: Examine the wallet.** The user asks for the full portfolio, which includes DeFi (decentralized finance) positions and perp (perpetual futures) positions. Follow-up questions can cover realized and unrealized PnL (profit and loss), the wallet's top counterparties, and related addresses such as first funders and deployers.

**Step 4: Look up a holding.** One token in the portfolio is unfamiliar, so the user asks about it. The plugin can supply the price, market cap, supply, holders, volume and liquidity of any token, together with Nansen's quantitative momentum and risk scores.

At the end, the user has located the wallet, seen its positions and connections, and profiled one of its tokens, all with read-only tools.